**Reply to an access request: usage reports and encryption keys**

> *Request:* I have `roles/claude.user` on our Google Cloud project for Claude Models on Google Cloud (Anthropic managed). My monthly script gets HTTP 403 on the usage, cost and key registration routes. It only reads, so would adding `roles/claude.viewer` fix it?

Adding Viewer would change nothing, because User already contains everything in Viewer. Your script needs permissions that neither role has:

```
GET /v1/organizations/usage_report/messages              usageAnalytics.list
GET /v1/organizations/analytics/usage                    usageAnalytics.list
GET /v1/organizations/analytics/cost                     costAnalytics.list
GET /v1/organizations/external_keys                      externalKeys.list
GET /v1/organizations/external_keys/{external_key_id}    externalKeys.get
```

Of the three predefined roles, `roles/claude.admin` is the only one that includes these four permissions. Viewer's read access covers workspace resources, while Admin adds the permissions that are checked on the Anthropic organization.

Granting Admin gives the script more than reads. The role also carries `externalKeys.create` (`POST /v1/organizations/external_keys`), plus `externalKeys.update` and `externalKeys.delete`, which authorize `POST` and `DELETE` on `/v1/organizations/external_keys/{external_key_id}`. Together, the `externalKeys` permissions manage the organization's encryption key registrations, so the script's identity could add, change or remove one.

If you later look for the script's calls in the audit logs, they are split by type. Google Cloud records the routes under `/v1/organizations/external_keys` in Admin Activity audit logs, and that includes the two `GET` routes above. The usage and cost routes follow the rule for most routes, whose audit log type is Data Access. Data Access logs are off by default.